Owen co-owns a small brewery and is preparing to meet a lender. He asks for the exact return on every campaign he ran, hoping for one clean figure per line.

The ad-manager skill in Anthropic's Small Business plugin warns Claude against supplying that. ROI, or return on investment, cannot be stated as one exact number per campaign, the skill says, because the ad platform and the CRM (the business's customer-tracking system) measure different things and always disagree. It calls a single confident figure "fiction" and points out that owners take these numbers to lenders and partners, which is Owen's situation. Its bad example is:

```
Paid social ROI: 4.2x
```

The honest answer, according to the skill, is that no such number exists. Its good example instead reports what the platform counted alongside what the CRM recorded, so the disagreement between the two is visible.